A QA engineer is hand-writing test messages for a Model Context Protocol (MCP) travel server that asks users to confirm bookings. She wants to know where a message states the protocol version, who is calling and what the caller supports.

In the MCP 2026-07-28 example of elicitation (a server requesting user input), that information travels in `_meta`. Each `tools/call` request, both the first call and the retry, carries this inside `params`:

```json
"_meta": {
  "io.modelcontextprotocol/protocolVersion": "2026-07-28",
  "io.modelcontextprotocol/clientInfo": {
    "name": "example-client",
    "version": "1.0.0"
  },
  "io.modelcontextprotocol/clientCapabilities": {
    "elicitation": {}
  }
}
```

The empty `elicitation` object declares support for form mode only. The server identifies itself in the `_meta` of its results, both the one asking for input and the final one:

```json
"_meta": {
  "io.modelcontextprotocol/serverInfo": {
    "name": "travel-server",
    "version": "1.0.0"
  }
}
```

Her fixtures can follow that layout, with `clientInfo` and `serverInfo` each holding a `name` and a `version`.